**True or false? Five statements about async tools in Claude Managed Agents**

Async tools, a beta feature, let a Managed Agents agent continue its work and its conversation while tool calls are running. Judge each statement, then read the answer.

**1. Only Claude 5 generation models support the feature.**
False. Claude Opus 4.8 is listed too, and it is the only earlier model that is. It is supported on the Claude API, Claude Platform on AWS, and Claude Models on Google Cloud (Anthropic managed).

**2. Several Haiku models are available.**
False. Claude Haiku 5.5 is the one Haiku model listed, and it is supported on all three platforms.

**3. Claude Platform on AWS supports 11 models.**
True. They are Claude Haiku 5.5; Claude Sonnet 5, Claude Sonnet 5.5 and Claude Sonnet 5.6; Claude Opus 4.8, Claude Opus 5, Claude Opus 5.5 and Claude Opus 5.6; and Claude Fable 5, Claude Fable 5.1 and Claude Fable 5.2.

**4. A session's transcript disappears once the agent finishes.**
False. Sessions are stateful resources, and a transcript stays until you delete it. Async tools in Claude Managed Agents are not eligible for zero data retention (ZDR). The sole exception is self-hosted Managed Agents under Legacy ZDR.

**5. Leaving async tools off makes a Managed Agents session eligible for HIPAA.**
False. Async tools are not eligible for HIPAA, and neither is any other Managed Agents sub-feature, because the restriction applies to all of them. The Legacy ZDR exception belongs to the ZDR status, and the HIPAA status lists no exception.